**Ctrl+J and backslash-Enter in Claude Code**

Ctrl+J inserts a line break in the Claude Code CLI prompt without submitting the message. Typing a backslash (`\`) and then pressing Enter does the same thing. Both methods work in every terminal and need no setup. They exist because Enter pressed alone submits the message, so a multiline prompt needs another way to start a new line.